The field below reports why a fallback credit token failed:

```
usage.fallback_credit.status.reason
```

It is found in the response to a retry under fallback credit, the Claude Platform beta that discounts cached tokens when a refused request moves to another model. Logging it is most useful for best-effort retries, which are served at the normal price if the token fails. The credit is never applied later to a retry that was already served at that price.